**Questions and answers: getting better custom visuals from Claude**

Custom visuals are charts, diagrams and interactive visuals that Claude builds inside a conversation. The feature is in beta on Claude web and desktop, in chat and Cowork.

*Do I have to switch the feature on?*
No. Claude decides when a visual would help based on what you ask. You can also request one directly with "chart this data," "draw this as a diagram" or "show me how this changes over time."

*Why did I get paragraphs instead of a diagram?*
Custom visuals are in beta, so Claude may not generate one every time you expect it, and the quality and complexity of what it builds will vary. Try again with a more explicit request, such as "chart this for me" or "show me a diagram of how this works."

*Which model suits a complex visual?*
Opus performs best at visualization tasks. Choosing a more intelligent model is recommended when the visual you want is complex.

*How do I fix a visual that is almost right?*
Ask for the change as you would ask for an edit to text. Requests like "add a third option to the comparison" or "make the chart show monthly instead of yearly" let Claude update or rebuild the visual within the same conversation.

*Can I set a personal style?*
Yes. Tell Claude something like "make all my visualizations pink," and Claude will remember it.